**New to this: can I set `clear_at` on a user message, or give it something like "after two turns"?**

Neither works. In the Claude Messages API, `clear_at` (beta, header `mid-conversation-system-clear-at-2026-08-21`) belongs only on messages with `role: "system"`, and it accepts two values. `"never"`, the default, has the model receive the text on each request that includes the message. `"next_user_message"` stops the text from rendering once a later user message exists.

Using it on another role, or with another value, produces these validation errors respectively:

```text
messages.3.clear_at: clear_at is only permitted on role 'system' messages
messages.3.clear_at: Input should be 'next_user_message' or 'never'
```

To show a reminder on a later turn too, append another copy after the next user message.